A product manager for a patent-search assistant asks how much a cheaper refusal retry would save per incident. Each session holds about 100,000 cached tokens of prior filings.

Fallback credit, a Messages API beta (`fallback-credit-2026-07-01`), is the feature to price. A refusal returns a token, and a retry on another model that sends it pays the cache-read price rather than the cache-write price for what the first model read from cache.

As a worked example, assume 100,000 cached tokens and a fallback model whose input costs $5 USD per million tokens. Caching them again costs $0.625 USD with no token and $0.05 USD with the token. These figures hold only for that example, because the cache-read price differs by model, so the estimate should use the chosen fallback model's own rates. The refusal and the retry's other tokens are still billed normally.